**Tool interactions in place of long prompts or RAG**

Writing a highly detailed prompt is one way to supply background to an agent, and a retrieval-augmented generation (RAG) process is another. A third option lets the agent collect what it needs by calling tools against the real system. This third approach, known as environmental context, is the one that both Computer Use and Claude Code rely on.